**Comparison: What Kuliko Claims and Which Tools Its Claude Plugin Lists**

The Claude marketplace listing for the Kuliko AI study plugin has two parts: Kuliko's description of its product and a list of tool names. The table sets the claims beside the tools whose names relate to them. The pairing is inferred from the names.

| Kuliko's claim | Tools with related names |
|---|---|
| It is built on spaced repetition (review spread over time). | `get_flashcard_due_counts` |
| It is built on active recall (answering from memory). | `get_quiz_questions` |
| It tracks progress. | `get_quiz_results`, `get_quiz_status`, `list_quiz_attempts` |

One more tool, `get_subscription`, has no matching learning claim.

Other statements in the description are broader than any single tool. Kuliko says that the product adapts to a user's learning and helps the user concentrate on what needs practice next. Its stated goal is mastery and real understanding, as opposed to shortcuts or memorized answers. Kuliko also says that one study library organizes every subject, and that a user's subjects, study materials and progress remain tied to the Kuliko account.

Sharing shows the reverse pattern, since the descriptive text does not mention it while seven tools are named for it. Share groups are covered by `create_share_group`, `get_share_group` and `list_share_groups`. Membership is covered by `add_share_group_member` and `remove_share_group_member`. The last two tools, `list_outgoing_shares` and `revoke_share`, are named for listing outgoing shares and revoking a share.